**Claude can't tell me today's weather. Is there a flag for live data?**

*I'm calling the Messages API from Python and assumed a setting like "internet on" existed. I can't find one.*

Live web access comes from a tool that you list in the request's `tools` array. For basic web search, the entry's type is `web_search_20250305` and its name is `web_search`:

```python
client = anthropic.Anthropic()

response = client.messages.create(
    model="claude-opus-5-6",
    max_tokens=4096,
    messages=[{"role": "user", "content": "What's the weather in NYC?"}],
    tools=[{"type": "web_search_20250305", "name": "web_search", "max_uses": 5}],
)
print(response)
```

This request sends the question to Claude Opus 5.6 with web search available. The API runs the searches for you, and the final response carries citations for its sources. The `max_uses` field is optional; here it caps the turn at five searches.